**Surfacing renewal dates and key obligations from Claude**

Renewal dates and key obligations are the two examples of insights that one Claude marketplace plugin says it can surface instantly from a user's agreement data. By the account on its marketplace page, the user works in natural language, both to connect with that data and to create automated workflows. The plugin making these claims is Docusign, listed at claude.com/marketplace/plugins/docusign.